An instruction against unrequested tidying limits Claude Fable 5 to the code change that was asked for when it runs at higher effort (the setting that trades intelligence against latency and cost). It forbids extra features, refactoring and abstractions beyond the task, and can include these lines:

```text
Don't design for hypothetical future requirements: do the simplest thing that works well.
Only validate at system boundaries (user input, external APIs).
```

The instruction can also exclude error handling and fallbacks for scenarios that cannot happen, as well as feature flags or backwards-compatibility shims where the code can simply be changed.